# The environment worker: where it lives, when it runs, what it serves

Every self-hosted sandbox in Claude Managed Agents (beta, header `managed-agents-2026-04-01`) depends on an environment worker. Anthropic places each new session in the environment's queue, and the worker, a process on infrastructure you control, claims it and executes the tool calls that Claude requests. Four design questions shape that process.

The first concerns location. Anthropic explains how to build a worker on any sandboxing platform, so no particular host is mandatory. Eleven providers have gone further and published guides for their own products: AWS Lambda MicroVMs, Blaxel, Cloudflare, Daytona, E2B, Fly.io, GKE Agent Sandbox, Modal, Namespace, Superserve, and Vercel.

Timing is the second question. Deploying workers means picking a deployment pattern. A worker may be always on, or webhooks may trigger workers.

Third comes the set of tools. A worker can serve custom tools that you supply. Those tools may come from an MCP server inside your own network, which you wrap as custom tools. Doing so lets you skip an MCP tunnel, the separate mechanism that controls how Anthropic reaches MCP servers in your network.

The last question is about memory. When the worker claims a work item, it downloads the agent's skills and the session's memory stores. Anthropic stores both, and the sandbox holds a copy for the session. To make memory stores work in this setting, the operator prepares the host and configures sync, and also plans for two special cases: stores that are read-only, and conflicts.